**Briefing: The Reported Results of Law&Company's SuperLawyer**

*Subject.* SuperLawyer is the Claude-powered AI legal assistant that Law&Company offers to lawyers in South Korea. Every figure in this briefing is reported in Anthropic's customer case study on the company.

*Adoption.* Within 180 days, SuperLawyer attracted 6,000 users. That number equaled 20% of South Korea's practicing lawyers.

*Conversion and retention.* The free-to-paid conversion rate reached 60.2%, and second-month retention stood at 79.1%.

*Efficiency.* Lawyers using the product increased their efficiency 1.7x, saving 25 minutes per hour of work. Taken collectively, legal teams saved over 2.3 million work hours in the first 180 days.

*Survey findings.* Among SuperLawyer users, 92.5% said that they saved time, and 46.8% saved over 30 minutes per hour of work. On the financial side, 70% reported cost savings, with 30% noting a "meaningful reduction in costs."

*Speed.* Response times fell by over 40% while high accuracy was maintained. The case study credits this to recent improvements that included the adoption of Claude 3.5 Sonnet, so the model upgrade is named as one part of the change.

*Reading the figures.* Two numbers share the 180-day window, namely the 6,000 users and the 2.3 million hours. Two others describe time saved per hour and should be kept apart: 25 minutes is the headline efficiency figure, while "over 30 minutes" applies to the 46.8% of users in the survey results.